# Worked example: from a single-cell reference to per-spot proportions

A researcher follows the DestVI deconvolution workflow in the scvi-tools skill of Anthropic's bio-research plugin. That workflow has six steps, and the first three are done: the spatial data is loaded as `adata_spatial`, the single-cell reference is loaded as `adata_sc`, and both are subset to common genes. Three steps remain: train the reference model, train DestVI and get cell type proportions.

The reference model is CondSCVI (conditional scVI), which the DestVI workflow requires and which is trained first, on the single-cell data. The researcher registers the `counts` layer and the `cell_type` labels, sets `n_latent=20`, trains for at most 200 epochs and plots the `elbo_train` history.

```python
scvi.model.CondSCVI.setup_anndata(adata_sc, layer="counts", labels_key="cell_type")
sc_model = scvi.model.CondSCVI(adata_sc, n_latent=20)
sc_model.train(max_epochs=200)
sc_model.history['elbo_train'].plot()
```

DestVI is then built from that trained model with `from_rna_model`, which takes the spatial data and `sc_model`. Training uses `max_epochs=500`.

```python
scvi.model.DestVI.setup_anndata(adata_spatial, layer="counts")
spatial_model = scvi.model.DestVI.from_rna_model(adata_spatial, sc_model)
spatial_model.train(max_epochs=500)
```

Finally, `get_proportions()` infers the cell type proportions at each spot. Each cell type gets its own `obs` column named with the prefix `prop_`, and squidpy (imported as `sq`) draws the first six in three columns.

```python
proportions = spatial_model.get_proportions()

for ct in adata_sc.obs['cell_type'].unique():
    adata_spatial.obs[f'prop_{ct}'] = proportions[ct]

sq.pl.spatial_scatter(
    adata_spatial,
    color=[f'prop_{ct}' for ct in adata_sc.obs['cell_type'].unique()[:6]],
    ncols=3
)
```